**How do I point Claude at one specific chart on a slide without describing it in a long message?**

Leave a comment on it. In Claude Slides, turn on comments, click the chart or piece of text you want changed, and type your request. Make sure Send to Claude stays checked, then post the comment. Claude makes the change and answers in that comment thread. Comments are meant for changing one part of a slide. One condition applies: sending a comment to Claude requires edit access to the deck, so someone without edit access can't trigger changes this way.